A fresh Linux container is provisioned for each session in Claude Managed Agents (beta), so one session's sandbox is isolated from the next. You do not have to describe that container's setup again every time. The setup lives in an object you create once and share across as many sessions as you like, called an environment. With the Python SDK, a call such as `client.beta.sessions.create(agent=agent.id, environment_id=environment.id)` supplies its ID as a string.